**Both of my calls to Claude came from the same Python script, seconds apart. Shouldn't the second one know what I said in the first?**

No. The Claude Messages API is stateless by default and doesn't remember earlier requests. Unless you use message threads (a beta feature in which the API keeps the conversation), every request's `messages` list has to hold the whole history. Here the third message arrives with the two turns before it:

```python
import anthropic

message = anthropic.Anthropic().messages.create(
    model="claude-opus-5-6",
    max_tokens=1024,
    messages=[
        {"role": "user", "content": "My dog is called Pixel."},
        {"role": "assistant", "content": "Nice to meet Pixel!"},
        {"role": "user", "content": "What's my dog's name?"},
    ],
)
print(message)
```

That `assistant` turn is hand-written. In a live conversation, use the previous response's `content` array, unchanged.